To let Claude draw on several packaged capabilities in one Messages API call, a developer lists each one by a pair of values and adds one tool. The pair is the Skill's `type` together with its `skill_id`, and the required tool is code execution. For a task that combines two Agent Skills, the request carries two such pairs. The list that holds them is `container.skills`.